Helen, a bookkeeper, recently moved from an iPhone to an Android phone. On the old phone she would ask Claude to add a reminder to chase an unpaid invoice. On the new one Claude doesn't create it, and she wonders which permission she missed.

The cause is the platform. Reminders are exclusively available on Claude for iOS, so Claude can't create or manage reminders on Android.

Claude on Android does work with other time-based apps, on all Claude plans. It can add an event to her calendar, requesting calendar access if she hasn't already granted it, so she might ask, "Schedule an invoice follow-up for next Thursday at noon." It can also set an alarm or start a timer through the phone's Clock app, which then notifies her as normal.